**Hiding thinking text, capping output, or budgeting an agent loop**

An application that wants Claude API responses free of thinking text sends `"omitted"` as the `display` value in its `thinking` configuration, and the thinking blocks come back empty. One that needs a ceiling Claude will not write past uses `max_tokens`, which applies to each request. If the aim spans all the steps of an agent loop, the matching feature is a task budget, which acts as a target for the loop as a whole.

```json
{
  "thinking": {"type": "adaptive", "display": "omitted"}
}
```